`user` and `assistant` are the message roles that carry tool use in the Claude API; there is no special `tool` or `function` role of the kind some other APIs have. Messages hold arrays of `text`, `image`, `tool_use` and `tool_result` blocks. A `user` message includes client content and `tool_result` blocks, while an `assistant` message contains AI-generated content and `tool_use` blocks, like this one:

```json
{
  "type": "tool_use",
  "id": "toolu_01A09q90qw90lq917835lq9",
  "name": "get_weather",
  "input": { "location": "San Francisco, CA", "unit": "celsius" }
}
```